Every Friday, a community programs coordinator at a nonprofit has to tell her colleagues what the week's chat added up to. Dozens of threads have gone by, and she needs to work out which topics kept recurring and write them up in an orderly way. Switching between several tools to do this breaks her concentration.

The Slack plugin, which connects Claude Cowork to a Slack workspace through the official Slack MCP server, is aimed at this kind of job. Its marketplace listing says that users can surface insights from live conversations, synthesize channel activity, analyze discussions and identify key themes. It also says they can draft structured updates directly within the team's collaboration environment, without leaving their workflow.

Once her Slack workspace is connected, the coordinator can ask in ordinary language for the week's key themes and a structured update for her colleagues.